**Comparison: the two kinds of index tools in the MSCI Connector**

Index research is the first of five areas that MSCI names for its MSCI Connector for Claude. By MSCI's account, the connector gives entitlement-based access to the company's proprietary data and analytics, and its coverage also extends to portfolio risk, sustainability, climate and private assets research. Nine of the connector's tools have `index` in their names, and those names divide into a data set and a methodology set.

*Index data tools.* Six tools belong here:

- `get_index_dashboard`
- `search_index_indexes`
- `search_index_datapoints`
- `search_index_securities`
- `fetch_index_data`
- `fetch_index_timeseries`

*Index methodology tools.* Three tools belong here:

- `list_index_methodologies`
- `search_index_methodology`
- `search_index_methodology_stack`

The two sets differ first in size, since the data set has twice as many tools as the methodology set. They also differ in their opening verbs. The data tools start with `get`, `search` or `fetch`: one `get` tool names a dashboard, three `search` tools name indexes, datapoints and securities, and two `fetch` tools name data and timeseries. The methodology tools start with `list` or `search`, and none of them begins with `get` or `fetch`.

The only verb that the sets share is `search`, which opens three data tools and two methodology tools. The two methodology search names are easy to confuse, because `search_index_methodology_stack` is the same as `search_index_methodology` with `_stack` added at the end.